The reference-data fetch in the `fraud-detection` skill (anthropics/healthcare) has two prerequisites. It needs `unzip` and `pdftotext` on PATH; `pdftotext` comes from poppler, which can be installed like this:

```bash
brew install poppler
```

It also needs real network egress. If the fetch reports "Could not resolve host" for cms.gov or oig.hhs.gov, the command sandbox is blocking the connection, and the skill says to re-run the fetch with the sandbox disabled.